An engineer adding an AI assistant to a reporting tool has sketched a large retrieval system for feeding it information and suspects the design is heavier than necessary. Omni chose a simpler route. In "The Claude Code guide for startups" (August 20, 2026), Chris of Omni said: "We took inspiration from [Anthropic's] file vs embedding approach, which emboldened us to keep things simple in our own product." He said Omni thereby avoided a lot of the complexity that would have come from a RAG (retrieval-augmented generation) pipeline. Omni borrowed a second idea for its interface. The team saw how Claude Code's harness was enabling users to do things in parallel and adapted some of those concepts into Omni's own UI.